**Q: I assumed that a session store outage kills the agent run. Should I wrap `query()` so it restarts when my backend is down?**

That assumption is mistaken. A `SessionStore` is the adapter through which the Claude Agent SDK mirrors transcripts to your storage, and an outage there doesn't interrupt the agent, because the Claude Code subprocess writes each transcript entry to local disk before the SDK forwards it to `append()`.

When a batch still fails after its retries, the SDK does four things: it logs the error, puts a system message into the iterator, drops that batch, and carries on with the query. The message has this shape:

```typescript
{ type: "system", subtype: "mirror_error" }
```

The agent keeps working, but the dropped batch is missing from your store.